**`getMyself()` and self video in the Zoom Video SDK for Windows**

`getMyself()` returns the local user in a session, and the `video-sdk/windows` skill of the partner-built Zoom plugin (anthropics/knowledge-work-plugins) uses it to fix two problems. If you can't see yourself, you subscribed to the wrong user, so use `session->getMyself()` for self video. If you see yourself in the remote list, self was not excluded, so check `if (user != myself)` before subscribing:

```cpp
IZoomVideoSDKUser* myself = sdk->getSessionInfo()->getMyself();
if (user != myself) {
    SubscribeToUser(user);
}
```

`SubscribeToUser` is a helper in the skill's example class.